**`Transport`, `AsyncTransport` and `ProxiesTypes` on 1.x**

`Transport`, `AsyncTransport` and `ProxiesTypes` break in the `anthropic` Python SDK 1.x and give way to their `httpx2` names. The change follows from the SDK's HTTP layer moving from `httpx` to its maintained fork, `httpx2`. The same rule covers every `httpx` object passed to the SDK or received from it, including custom transports, auth flows and event hooks: each has to be the `httpx2` version.

```python
import httpx    # 0.x: objects exchanged with the SDK
import httpx2   # 1.x: objects exchanged with the SDK
```